**What should my loop do with a tool name it doesn't recognize?**

*Should I skip it or raise an exception?*

Answer it with a failed result. Anthropic's async tool loop tutorial for the Claude Messages API knows three names: `run_tests`, `list_packages`, and `wait`. Any other name reaches a fallback case, which builds a `tool_result` with `"status": "failed"` and text that names the tool. In Python, where `call` is the `tool_use` block:

```python
{
    "type": "tool_result",
    "tool_use_id": call.id,
    "content": f"Unknown tool: {call.name}",
    "status": "failed",
}
```

This block travels in the same `user` message as the other results for that response. The call has an answer, and the loop carries on with its next request.